CREparser Deal Review handles appraisals and preliminary deal documents as well as leases and rent rolls. According to its Claude marketplace listing, the commercial real estate connector abstracts appraisals and tests their valuation arithmetic. The listing also says that it compares a letter of intent or a term sheet with the signed lease.